`delta.index` and `event_id` are the two addressing fields of an `event_delta`, the Claude Managed Agents (beta) event that carries a piece of preview text. `event_id` identifies the event that the text extends, and `delta.index` identifies the content block inside it. For a previewed `agent.message`, these events follow the opening `event_start`:

```json
{
  "type": "event_delta",
  "event_id": "sevt_01abc...",
  "delta": {
    "type": "content_delta",
    "index": 0,
    "content": {
      "type": "text",
      "text": "Here is the summary"
    }
  }
}
```